A web search tool definition in the Claude Messages API pairs a versioned `type`, for example `web_search_20250305`, with `"name": "web_search"`. Optional parameters refine it. `max_uses` limits the number of searches, `allowed_domains` admits results only from the listed domains, `blocked_domains` excludes results from the listed domains, and `user_location` localizes results. Only one of the two domain lists can appear in a request.

```json
{
  "type": "web_search_20250305",
  "name": "web_search",
  "max_uses": 5,
  "allowed_domains": ["example.com", "trusteddomain.org"]
}
```